**The data a client receives for weather alerts**

A client that asks the example MCP (Model Context Protocol) weather server for alerts can expect five strings per alert: `event` for the kind of weather event, `area` for the area covered, `severity` for how severe it is, `description` for what is happening, and `instructions` for what people there should do. These items arrive in an `alerts` array inside an object, and the array has no items if nothing is active. In the TypeScript MCP SDK version (2.0.0 or higher), this shape is the zod schema `alertsOutputSchema`, attached when `get_alerts` is registered:

```typescript
outputSchema: alertsOutputSchema,
```